**Discounts, subagents and the spend cap**

An organization with a negotiated discount still has its Claude Managed Agents spending measured at undiscounted public prices for capping purposes, so the limit trips no later than the real bill would reach it. Tokens used by subagent threads count toward the same total as every other thread in the session. Pricing the figures from `session.usage` against the public rate card yields the same number the platform tracks. These are the accounting rules of the session budget, available under the `managed-agents-2026-04-01` beta header.